Noor put the team's project settings in `.claude/settings.json` at the monorepo root. When she starts Claude Code from `packages/api/`, the root CLAUDE.md instructions clearly take effect, but the root settings seem to be ignored. She suspects a typo in the JSON.

The likelier cause is her starting point. The directory where `claude` is launched determines three things: which files Claude can read and edit without an additional permission grant, which CLAUDE.md files load into context at startup, and which project settings apply. The last two follow different rules. CLAUDE.md files load from the working directory and its parent directories, while project settings in `.claude/settings.json` are not inherited from parent directories in that way.

Noor should decide where she will launch `claude` first, and then check whether each settings file belongs at the repository root or in the subdirectory she starts from.